Long rehearsal-planning conversations with an orchestra's scheduling agent have started to end abruptly since an upgrade. The agent is wired to calendar, venue and travel systems with every available tool switched on, though it uses only a handful.

Those tools arrive through MCP servers, and each one has an input schema that describes its arguments. Self-hosted Claude Managed Agents 0.20.0 allowed each model request to carry up to 256 KiB more of these schemas. The extra content can raise the cost of every request. It also takes room in the context window, and a request that overflows the context window ends the session.

The remedy is to enable only the MCP tools that the agent needs. For the orchestra, that might be calendar lookup and room booking, with the rest of each server's tools left off.